A zero in the commitment column would suggest that a household has no commitment to a fund, so an empty field must not be written that way. This risk arises with Addepar, whose commitment and unfunded amounts may be returned blank; Claude either fills them from another alternatives platform that supplies them or marks the cells. Addepar still serves as the route for capital calls, cash coverage and reconciliation, combines publics and privates with lookthrough into what private funds hold, and gives fund names, strategy and vintage year. These instructions belong to alts-brief, a skill in Anthropic's Claude for Financial Advisors plugin.